**Project owner in GCP here. Is that all the access I need to set up federation to the Claude API?**

Google Cloud access covers only half of it. Workload Identity Federation (WIF), which lets a Google Cloud workload exchange its Google identity token for a Claude API access token, has prerequisites on both sides.

In Google Cloud, you need a project with a workload running on Cloud Run, Cloud Functions, App Engine, Compute Engine or GKE, with a user-managed service account attached (not the Compute Engine default one).

In the Claude Console, you need permission to create three resource types for your Anthropic organization:

- service accounts
- federation issuers
- federation rules

If you lack that Console permission, get it before starting. You should also be familiar with those three WIF concepts, since the setup relies on all of them.